A locksmith trade site offers a question box powered by Claude Haiku 5.5. Now and then a visitor gets no useful answer, and the logs show no error handling being triggered. The developer had assumed that a declined request would be passed to some other model automatically.

The field to inspect is `stop_reason`, which says why the response ended. Safety classifiers on Claude Haiku 5.5 can end a response with:

```
stop_reason: "refusal"
```

No server-side fallback exists for Claude Haiku 5.5, so the platform will not retry the request on a different model. Whatever happens next is up to the site's own code. The developer adds a check for `"refusal"` before displaying anything, and in that case shows a short notice that the question could not be answered, along with the site's contact form.